No webhook arrives from Anthropic when a Claude API user profile is restricted or banned, or when that enforcement action ends, even if your endpoint is registered correctly. The reason lies on Anthropic's side of the organization webhooks beta: delivery of `user_profile.enforcement_action_opened` and `user_profile.enforcement_action_resolved` isn't live. Registering an endpoint for those two types is allowed, and the event format is documented, so a handler can be built without any delivered event to copy from.